For the third time this week, Diego has told Claude Code that his project uses named exports, not default exports. He now keeps that sentence in a notes file so he can paste it again.

The better place is CLAUDE.md, the file where a project's conventions are recorded so that every Claude Code session starts with that context. Diego can have Claude turn his correction into a rule there:

```text
you keep using default exports when this project uses named exports. add a rule to CLAUDE.md so this stops happening
```

At the end of a working session he can also capture what is worth remembering for next time:

```text
summarize what we did this session and suggest what to add to CLAUDE.md
```

The first prompt asks Claude to add one known rule. The second asks for a summary and suggested additions.